**Monitoring replaced Claude Desktop policies from a collector**

To watch centrally for computers where Claude Code's managed settings drop a limit from the organization's Claude Desktop policy, an administrator sets `otlpEndpoint` so that Claude Desktop has a collector to report to. Setting `otlpDesktopLogLevel` to `off` suppresses the report, so that value has to be avoided. With Claude Desktop 5.1231.0 or later, the record to look for has the `service.name` value `claude-desktop` and the event name `desktop_local_policy_check_failed`.